**Q: What's on the day-of checklist that the termination-review skill produces?**

The default memo template in the `termination-review` skill (employment-legal plugin, Anthropic's claude-for-legal repository), used when no seed memos set the format, ends with this checklist:

```markdown
### Checklist for term day

- [ ] Final paycheck ready, correct amount, delivered per researched rule
- [ ] Continuation-coverage notices (COBRA / state analogs) prepared
- [ ] [State] unemployment notice prepared
- [ ] Severance agreement (if applicable) with the consideration period
      required for this specific situation
- [ ] Return of property / access cutoff coordinated
- [ ] [etc.]
```

Two items draw on research done earlier in the review: the paycheck follows the jurisdiction's final-pay rule, and any severance agreement carries the consideration period researched for that particular termination. The `[etc.]` line leaves room for more items.